**Decision guide: keep a subagent or fold it in?**

This guide follows Anthropic's October 22, 2026 Claude Platform article on folding subagents into the main agent loop. Subagents are agents orchestrated by a coordinator, each with its own instructions, tools, and context window. Anthropic credits them with being effective at parallel work, verification, and modular permissioning, calls them a core component of agent design, and relies on them in many of its own Claude Platform agents, such as its multi-agent research system.

**Step 1: Check whether any one of these conditions holds.** Anthropic recommends using subagents when:

- context bloat causes measurable performance degradation in a single agent loop, or
- multiple tasks need to run in parallel with fresh context windows that can be discarded once the task is done, or
- a single agent struggles to select appropriate tools, or the system prompt holds conflicting instructions.

**Step 2: If you go multi-agent, start small.** Choose the simplest pattern that could work, whether generator-verifier, orchestrator-subagent, or another.

**Step 3: Draw boundaries by context.** Each subagent should get a piece of work that needs little from the rest of the system and should hand back a compact result. Anthropic names three good candidates: independent research paths, separate components with clean interfaces, and black-box verification. It warns that agents split by problem type play a "telephone game," passing information back and forth while each handoff degrades fidelity.

**Step 4: Review an existing system.** For an agent already built in Claude Platform with multiple subagents, Anthropic's migration kit helps show which may make sense to fold into the main loop. Its guided workflow identifies your patterns, evaluates alternatives, and verifies the best approach. Try the included demo on a mock system before running the kit on your agent.